The SEC Filings Data Extraction Reference in the 3-statement-model skill of Anthropic's anthropics/financial-services repository places the financial statements in Item 8 of a 10-K and in Item 1 of a 10-Q. From there, it lists four key parts to extract for the model: the Consolidated Statements of Operations (the income statement), the Consolidated Balance Sheets, the Consolidated Statements of Cash Flows, and the Notes to Financial Statements, which supply schedule details.